**Won't I process events twice if I both stream and list a Claude Managed Agents session? I'm on the TypeScript SDK.**

You can receive some twice, and that overlap is worth having. Open the live stream before you list the history, so no event falls into a gap between the two calls. Anthropic's reference custom tool loop then sends both feeds through a single handler, `track`, which filters repeats:

```typescript
const sessions = client.beta.sessions;
const stream = await sessions.events.stream(session.id);
for await (const event of sessions.events.list(session.id)) track(event);
for await (const event of stream) track(event);

// first line of track(event):
if (!("id" in event) || seen.has(event.id)) return;
```

An event without an `id` is skipped, and so is one whose ID is already in the `seen` set. IDs enter that set when the event has a `processed_at` value.